**Troubleshooting: context editing flags and missing members in the Claude C# SDK**

*Problem: the context editing request carries `compact-2026-01-12`.*

That flag is for compaction, which uses `BetaCompact20260112Edit`. An edit of type `BetaClearToolUses20250919Edit` needs `context-management-2025-06-27` instead. Context editing is a beta feature, so the request uses `client.Beta.Messages.*` and the `Anthropic.Models.Beta.Messages` types. The corrected fields of `MessageCreateParams` look like this:

```csharp
Betas = ["context-management-2025-06-27"],
ContextManagement = new BetaContextManagementConfig
{
    Edits = [new BetaClearToolUses20250919Edit
    {
        Trigger = new BetaInputTokensTrigger(30000),
        Keep = new BetaToolUsesKeep(3),
        ClearAtLeast = new BetaInputTokensClearAtLeast(5000)
    }]
},
```

None of `Trigger`, `Keep` and `ClearAtLeast` is required, so leaving any of them out is not a mistake.

*Problem: the build fails with `error CS1061: 'X' does not contain a definition for 'Y'`.*

A member name is wrong. Search the installed assembly for the real one:

```bash
strings ~/.nuget/packages/anthropic/*/lib/*/Anthropic.dll | grep -i <term>
```

Edit `Program.cs` with what the search returns and compile again. The compiler reports a bad name within a few seconds. A reflection probe launched with `dotnet run` takes longer because of its slow first compile.

*Problem: searching the DLL for `stop_reason` finds nothing.*

Snake_case wire field names are stored in the DLL in a way that `strings` does not surface, so an empty result is expected. The C# property is the PascalCase form of the wire name: read `response.StopReason` for `stop_reason` and `response.Usage.OutputTokens` for `output_tokens`.